**When an MCP icon is served with a missing or generic type**

Sometimes the server gives no MIME type for an icon file, or gives only a generic one. The Model Context Protocol (MCP) icon object can then state the type itself, using a valid MIME type that matches the file, for instance "image/svg+xml" for an SVG or "image/png" for a PNG. The override goes in the optional `mimeType` property, which the proposal SEP-973 (created 2025-07-15) declares in TypeScript on `Icon`:

```typescript
mimeType?: string;
```